A customer success lead spends most of her day in her team's chat workspace and wants AI help there, but she also does longer research in the Claude app and wishes it could see what colleagues have discussed. On October 1, 2025, Anthropic introduced two ways to use Claude with Slack, and together they cover both needs. The first, Claude in Slack, adds Claude directly to a Slack workspace so that it can help inside Slack conversations. The second, the Slack connector, links Slack to the Claude apps so that Claude can search and reference relevant Slack messages during a conversation. She could draft a reply to a critical message with Claude in Slack, then have Claude search her workspace through the connector when a deeper research project needs that context.